**Organization settings to check before uploading scvi-tools**

Organization settings in Claude.ai is where an Organization Owner on a Team or Enterprise plan prepares for uploading the `scvi-tools` skill, the scVI-Tools skill bundle for single-cell analysis. The owner opens Organization settings, searches for "Skills" and clicks the first result. There, the owner makes sure that two switches are turned on: the one for skills and the one for code execution.